`inference_hooks_request_failed_open` is an activity type returned by `GET /v1/compliance/activities` in the Claude Compliance API. It records a request that proceeded without Inference hooks inspection. Two conditions lead to it: a verdict could not be obtained, and the organization's Inference hooks configuration is set to fail open. The `reason` field explains why inspection returned no verdict, with one of four values: `"endpoint_error"`, `"endpoint_timeout"`, `"internal_error"` or `"unspecified"`.